# Worked example: cache efficiency and total tokens from the Messages Usage API

A team wants a week of Claude API caching figures from Anthropic's Admin Messages Usage API (`usage_report/messages`), which returns token counts in time buckets, fixed intervals of aggregated usage.

**Picking the bucket size.** The `bucket_width` parameter accepts three values. With `1m`, a request holds at most 1440 one-minute buckets for high-resolution analysis, which is one day. With `1h`, the ceiling is 168 buckets at medium resolution, exactly seven days. With `1d`, up to 31 daily buckets fit. The team chooses `1h`.

**The counts.** Suppose the week's results add up to these illustrative numbers:

| Field | Meaning | Tokens |
|---|---|---|
| `uncached_input_tokens` | New input | 200,000 |
| `cache_creation.ephemeral_5m_input_tokens` | Cached for reuse | 150,000 |
| `cache_creation.ephemeral_1h_input_tokens` | Cached for reuse | 50,000 |
| `cache_read_input_tokens` | Cached tokens reused | 600,000 |
| `output_tokens` | Claude's responses | 80,000 |

Cache creation is the sum of the two fields nested in `cache_creation`: 200,000.

**Cache efficiency.** The Claude Cookbook's Usage & Cost Admin API guide defines it as cache reads divided by total input, times 100. Total input is uncached input plus cache creation plus cache reads, here 1,000,000, and output tokens are not part of it. The efficiency is 600,000 / 1,000,000 × 100 = 60.0%. In Python:

```python
total_input_tokens = total_uncached_input + total_cache_creation + total_cache_reads
cache_efficiency = (
    (total_cache_reads / total_input_tokens * 100) if total_input_tokens > 0 else 0
)
```

The condition yields 0 for a period with no input tokens at all.

**Total tokens.** The Cookbook's per-model example counts all four categories, output included: 200,000 + 80,000 + 200,000 + 600,000 = 1,080,000 tokens.